A newsletter generator summarizes posts from a company blog. Its developer put `example.com/blog` in the allow list of both web tools on the Claude API. Searching finds the posts, yet Claude cannot open any of them with web fetch.

The two server tools read `allowed_domains` and `blocked_domains` entries differently. Web search understands subpaths and matches whatever follows the path, so `example.com/blog` covers `example.com/blog/post-1`. Web fetch compares the domain alone, and an entry containing a path never matches one of its URLs.

Each tool therefore gets its own entry, with the path kept for search and dropped for fetch:

```json
[
  {
    "type": "web_search_20250305",
    "name": "web_search",
    "allowed_domains": ["example.com/blog"]
  },
  {
    "type": "web_fetch_20250910",
    "name": "web_fetch",
    "allowed_domains": ["example.com"]
  }
]
```

Search stays limited to the blog, while fetch can reach the whole domain.